In its preview step, the TRES Finance tres-asc845-swap-reprice-skill, which adjusts swap inflow values to match outflow values under ASC 845, tells Claude to show aggregate statistics alongside the per-transaction table. These are the total transactions affected, the total outflow fiat, the total inflow fiat before repricing and the total inflow fiat after it. Two more figures complete the list: the net residual of the clearing account before and after, which should go to $0, and the count of subtransactions that were already manually priced and are being overwritten.